The error log of a hotel concierge chatbot shows HTTP `400` responses labeled `thread_unsupported_request`. The hotel group's Claude API organization has zero data retention (ZDR), and the failures began when a developer added `thread` to the bot's `/v1/messages` calls so that guest conversations would be held on Anthropic's side.

That error comes from the retention arrangement. Message threads, the feature behind `thread`, are not ZDR eligible. Under both Legacy ZDR and Enterprise Frontier Safeguards ZDR (EFS ZDR, in beta), the Claude API blocks some requests that include `thread` and answers with this `400` error.

The fix is to remove `thread` and send the full conversation in the request. The concierge bot keeps each guest's history itself and submits all of it to the Messages API, which is eligible for both forms of ZDR.